An immigration clinic director is installing the Claude for Law School Clinics plugin (legal-clinic), from Anthropic's claude-for-legal repository. He asks whether every student draft will now have to sit in a holding line for his sign-off, whether he likes it or not.

It will not. The plugin's supervisor-review-queue skill, which holds student work for professor approval, is optional. It is active only when Supervision style is "formal review queue" in this file:

```
~/.claude/plugins/config/claude-for-legal/legal-clinic/CLAUDE.md
```

With any other setting, the skill stays dormant. The choice comes up in the cold-start interview, where the plugin asks the professor at setup which supervision model they want. The formal queue is one of three options. The director makes that decision himself during setup, and he can change it later if he wants a different arrangement.